**Billing permissions on Claude Team and Enterprise plans**

Billing permissions on Claude Team and Enterprise plans belong to the Owner and Primary Owner roles. They cover three things: viewing and paying invoices, adding or modifying billing methods, and provisioning new seats. Among the four built-in roles, Users and Admins hold none of these permissions, even though Admins are able to invite new members.